Two passes out of three still counts as a rejection when a developer uses an eval to lower what a Claude app costs without giving up quality. A change is kept only if its score on held-out cases lands inside the agreed band, its cost falls past the agreed margin, and the data show the effect that was predicted for it. All three tests are settled ahead of the first round of the search. They are called the adoption gates: quality band, cost margin and mechanism.